A marketing platform asks an agent for a short launch email, and the automatic quality check comes back with `failed`. The developer assumes the copy was weak and starts rewording the brand guidance.

The value means something different in Claude Managed Agents (beta, header `managed-agents-2026-04-01`). An outcome pairs a `description` of the wanted result with a rubric that a grader scores against. `span.outcome_evaluation_end` returns `failed` when the rubric does not apply to the deliverables, for example when description and rubric contradict each other. The session then transitions to `idle`, whereas `needs_revision` sends the agent into another cycle.

Comparing the two fields, she finds her template attached the spreadsheet rubric, which demands an .xlsx file with labeled sheets, to an email task. She pairs the description with an email rubric and sends a new `user.define_outcome` event.